Knowing how a Claude Managed Agents request looks in cURL, or in a different language's SDK, does not establish what the TypeScript binding is called. Names should be checked against the TypeScript SDK repository or the matching docs page instead of being extrapolated. Environments, agents and sessions are handled under `client.beta.environments`, `client.beta.agents` and `client.beta.sessions`, on a client built from the default import `Anthropic`. The package is installed with `npm install @anthropic-ai/sdk`.